Priya leads a small engineering team whose Claude Code work runs in a data-residency workspace. She tracks spending each week and wants to know whether the dollar figures Claude Code shows her developers account for the extra charge on inference that runs only in the US.

Since version 2.1.239, they do. That release changed Claude Code's cost estimates to include the 1.1× US-only-inference premium for data-residency workspaces. The change covers three places: the `/cost` command, the status line, and the `--max-budget-usd` flag.

To see the estimate, a developer types this in a session:

```
/cost
```

On 2.1.239, Priya should not multiply that figure by 1.1 herself, because the premium is already part of it. The estimate used with `--max-budget-usd` includes the premium as well. The change applies to data-residency workspaces.